`poll_status` is a read-only nested attribute of the `anthropic_federation_issuer` data source in the Anthropic Terraform provider. It gives the live state of Anthropic's JWKS (JSON Web Key Set) polling for the issuer. The value is populated on both single-issuer retrieval and list responses, including for archived issuers. It is typically null for inline-key issuers, which have no polling, and also when poll status is temporarily unavailable or polling has not started yet.

```hcl
output "poll_status" {
  value = data.anthropic_federation_issuer.example.poll_status
}
```